Deleting a Skill with `client.skills.delete(skill_id=...)` in the Claude Python SDK removes the custom Agent Skill and all of its versions with it. A custom Skill is an uploaded folder of instructions, scripts and resources, and it is shared across its workspace: any API key with access to that workspace can delete it.

```python
client = anthropic.Anthropic()

client.skills.delete(skill_id="skill_01AbCdEfGhIjKlMnOpQrStUv")
```